`search` is a component included in Stack Internal, the Claude marketplace plugin made by Stack Exchange, Inc. Its description states when it applies: "Search Stack Internal when the user asks about their organization's knowledge, policies, technical decisions, or documentation, or explicitly asks to look something up in Stack Internal." That covers two cases, a question on one of the four named subjects and a direct request for a lookup.